**Wanting deep reference material available without sending it all**

Kwame maintains an assistant for an architecture practice. It needs detailed guidance for several document tasks, but most questions touch only one of them, and he dislikes loading everything up front.

Claude Skills handle this through progressive disclosure, a three-tier loading model that reveals a Skill's content in stages:

1. **Metadata.** Claude first sees only the Skill's name and description.
2. **Full instructions.** These are under 5k tokens and load when the Skill is relevant.
3. **Linked files.** Additional resources load only if needed.

To use this design, Kwame writes a clear name and description for each Skill, keeps its main instructions under 5k tokens, and moves lengthy reference material into linked files. A request about one task then pulls in that Skill's instructions, while the others stay at the metadata tier.